**`constraints/iam.managed.allowedPolicyMembers` for EFS storage**

`constraints/iam.managed.allowedPolicyMembers` is a Google Cloud organization policy constraint that lists single accounts. For customer-owned storage in Claude Platform's Enterprise Frontier Safeguards (EFS, beta), add every required account to it: Anthropic's seven service accounts and your project's Cloud Storage service agent. Each address takes the prefix `serviceAccount:` in a policy, as in this entry:

```text
serviceAccount:anthropic-efs-ingest@anthropic-storage-us.iam.gserviceaccount.com
```

If another sharing constraint also applies to the project, change that one as well. Allow up to 15 minutes for a policy change to take effect.